Three components make up Uber's overall AI security architecture, as Philip Martin, the company's Chief Information Security Officer, described it to Anthropic in an October 13, 2026 interview. One is an LLM gateway that builds a perimeter and controls how AI is used inside Uber. Another is Uber's open-sourced AI Detection and Response (ADR). The third, which Martin said he thinks will feed into ADR as a data source, is Anthropic's Enterprise Frontier Safeguards.